**Our build machines run Node 18, which was fine for our old MCP server. That should still be enough for v2 of the TypeScript SDK, yes?**

No. Node.js 18+ was the requirement for v1 (`@modelcontextprotocol/sdk`), and v2 (`@modelcontextprotocol/server`) requires Node.js 20+. The template package.json in the v2 guide of the mcp-builder skill, in Anthropic's anthropics/skills repository, sets a slightly more precise floor in its `engines` field and also declares `"type": "module"`:

```json
{
  "type": "module",
  "engines": { "node": ">=20.3" }
}
```

Machines on Node 18 need an upgrade before they run a v2 server, and a project that follows the template should target 20.3 or later.